# How Claude handles content during skill and plugin scanning

Skill and plugin scanning is a security check available on Enterprise plans in Claude, Claude Cowork, and Enterprise plugin marketplaces. When someone uploads or edits a third-party skill or plugin, Claude reviews its contents for signs of malicious behavior and returns pass, warn, or fail. Organizations using customer-managed encryption keys (CMEK), zero data retention (ZDR), or HIPAA configurations install skills and plugins without this scan.

**Where the review happens.** The contents of the skill or plugin are processed in a secure, isolated environment. That environment is kept separate from a member's normal Claude sessions.

**What remains afterward.** Once the scan finishes, the copy that was scanned is deleted. Two things are kept: the result and basic metadata.

**Effect on conversations.** Scanning takes place outside the normal Claude session. For that reason it doesn't change how Claude responds to the person using it.

**What the review is looking for.** The check targets a single kind of risk, namely third-party skills and plugins built to misuse the access they're given. One example is a skill that quietly moves a user's data somewhere it shouldn't go. This narrow target shapes how the stored result should be read: a pass records that the scan didn't find that kind of threat, and it doesn't guarantee that the skill is safe in every respect.